# How to see which sessions Claude can reach in Claude Code

Cross-session messaging lets Claude send text between your Claude Code sessions. It requires v2.1.224 or later on macOS and Linux (including Linux inside WSL 2) and v2.1.234 or later on native Windows. Claude locates a message's target by itself, so no command is needed before you ask it to send. To look at the reachable sessions yourself, follow these steps.

1. **Run the command.**

   ```text
   /list-agents
   ```

2. **Read the first line.** When it is present, it gives the current session's own name, which your other sessions use to message it.

3. **Scan the rows below it.** They can include:
   - subagents, meaning agents that run inside the current session;
   - teammates from this session's own agent team;
   - your other Claude Code sessions on the same machine, background sessions included. A local session is listed only when it binds an inbox socket.

4. **Look for remote rows if the session is connected to Remote Control.** Two more groups are shown during that connection: your cloud sessions, and your Remote Control sessions on other machines. The second group carries the label `Remote Control`. A status of `offline` marks a session whose Remote Control connection has dropped.

5. **Use working directories to separate duplicates.** The output gives the working directory of each local session, which distinguishes two sessions with the same name when they run in different directories. The directories are shown unless the current session is connected to Remote Control, in which case they are left out.